Kwame, a database administrator, is asked to approve an agent that runs shell commands next to his cluster's login string. Can the agent see that string, and can its reach be narrowed?

In the self-hosted sandbox of the MongoDB Atlas cookbook for Claude Managed Agents (anthropics/claude-cookbooks), the agent's `bash` tool runs inside the container, so the agent can read `MONGO_URI`, the variable holding the MongoDB connection string. The sandbox's README says this is fine when the task is trusted.

For least privilege, the README recommends swapping the built-in toolset for a custom worker tool that exposes a narrow `mongo_query(...)` instead of the raw URI.

If Kwame prefers the MongoDB shell to the bundled `pymongo`, he can add `mongosh` to the image from MongoDB's apt repo and call it this way:

```sh
mongosh "$MONGO_URI" --eval '…'
```